**A colleague mentioned LMTY Skills to me, and I assumed it was only for looking up background on a company. Is that all it does, or am I missing something?**

Company research is one of four uses, so that picture is incomplete. According to its Claude marketplace listing, the LMTY Skills plugin lets you research any company, and it also lets you track how your market and competitors are moving, prepare for competitive deals, and see what people say about you in public. The last of these is about your own public reputation, while the others concern companies, competitors and the market around you.